When several stakeholders need to look into the same portfolio results, one interactive dashboard can take the place of multiple static reports, because each person can explore the data directly. In Claude, such a dashboard is built as an interactive artifact, for example one with charts and drill-down for each holding. The user can then share that artifact with other members of the same organization.